The Owner role on Claude's Team and Enterprise plans is the one that adds a remote MCP (Model Context Protocol) server, and it adds the server for everyone in the organization. Members cannot use that server in the Claude app until an Owner has added it. Because of this dependency, check with an Owner before you start building the server.